The Claude Security GitHub Action has a rule about where credentials may not be. None should be left in the checkout, in `claude_args` (the extra arguments for Claude Code) or in `model_base_url` (the https URL of a model gateway). Variable names matter as well: no other secret should be kept in a variable whose name begins with `CLAUDE_` or `LC_`.